**Troubleshooting: a short prompt shows far more input tokens than expected**

*Symptom.* A Claude API request with a one-line user message and several tools, including bash, is billed for many more input tokens than the message contains.

*Cause.* Tool use requests are priced on all input tokens sent to the model, including those in the `tools` parameter, plus the output tokens generated. Check these contributors:

1. **Tool definitions.** Each tool's name, description and schema in `tools` consumes tokens.
2. **Tool traffic.** `tool_use` content blocks count in both requests and responses, and `tool_result` content blocks count in requests.
3. **The automatic system prompt.** Using `tools` makes the API include a system prompt that enables tool use. Its token count varies with the model and with `tool_choice`, and it is added to the request's normal tokens. A request with no `tools` and a tool choice of `none` adds 0 such tokens.
4. **The bash definition.** Beyond that system prompt, bash adds 325 input tokens on Claude 4.7 and later models and Claude Mythos Preview, or 244 on Claude 4.6 and earlier models.
5. **Bash results.** Long stdout or stderr output, error messages and large file contents use further tokens.

*If the charge is not tokens.* Client-side tools are priced like any other Claude API request. Server-side tools can add usage-based fees, such as the per-search charge for web search, so check whether the request includes one.

*Fix.* Run the full request through token counting, which includes tools in its input estimate and supports models that lack a published tool use system prompt size. Then shorten tool descriptions, drop unused tools and trim command output.